**`speed` on a managed agent's `model` field**

`speed` (`Speed` in C# and Go) is a setting in the `model` field of a Claude Managed Agents (beta) agent. The value `"fast"` runs the model in fast mode, which has premium prices. An update to a new model that leaves `speed` out makes it `"standard"`. To keep fast mode, include it in the update. In this Python example, `agent` is the retrieved agent and `new_model_id` names a model that supports fast mode:

```python
client.beta.agents.update(
    agent.id,
    version=agent.version,
    model={"id": new_model_id, "speed": "fast"},
)
```